**The Anatomy of a Claude Code Plugin**

Anthropic's GitHub repository anthropics/claude-plugins-official contains a plugin called plugin-dev, and one of its skills, plugin-structure (version 0.1.0), describes how a Claude Code plugin is laid out. Its description says to use it when a user asks to create or scaffold a plugin, set up plugin.json, add components or configure auto-discovery.

According to that skill, plugins follow a standardized directory structure with automatic component discovery. Five key concepts underlie the design. The directory layout is conventional, which allows components to be discovered automatically. Configuration is driven by a manifest, the file `.claude-plugin/plugin.json`. Organization is by component, meaning commands, agents, skills and hooks. Path references stay portable through `${CLAUDE_PLUGIN_ROOT}`. Finally, the skill distinguishes explicit component loading from auto-discovered loading.

The organizational pattern looks like this:

```
plugin-name/
├── .claude-plugin/
│   └── plugin.json          # Required: Plugin manifest
├── commands/                 # Slash commands (.md files)
├── agents/                   # Subagent definitions (.md files)
├── skills/                   # Agent skills (subdirectories)
│   └── skill-name/
│       └── SKILL.md         # Required for each skill
├── hooks/
│   └── hooks.json           # Event handler configuration
├── .mcp.json                # MCP server definitions
└── scripts/                 # Helper scripts and utilities
```

Two of the skill's critical rules govern where things sit in this tree. The `plugin.json` manifest must be inside `.claude-plugin/`. The component directories, by contrast, must be at the plugin root level, beside `.claude-plugin/` and never nested within it. A `commands/` folder therefore belongs at `plugin-name/commands/`, and placing it at `plugin-name/.claude-plugin/commands/` breaks the rule.